**Q: I pay for Claude Max with my personal card, but I'd like my company's name on the invoices. Can I do that?**

Yes. By default, an invoice for a Claude Pro, Max, or Ultra plan purchased on the web shows the name and address from your payment method as they were when the invoice was issued. To display another name, such as your company's, go to Settings > Billing and check "Use a different name on invoices" while adding or updating your payment method. The company name will appear on future invoices only. Invoices you already have keep the name they were issued with, since Anthropic can't edit or reissue them.